**Worked example: an archived Claude Security project that never moved**

Dana archived a payments project in the earlier version of Claude Security, the vulnerability-scanning capability that is in beta on Claude Enterprise plans. She now looks for it in the new experience and cannot find it.

**Why it is missing.** The earlier version was retired on November 23, 2026. Most projects were carried over automatically, each with its findings copied into a new project and its original archived. Projects that a user had already archived were among those left unmoved.

**What Dana cannot do.** Opening the earlier version is no longer possible, nor is exporting findings from it, and it runs no scans. She also cannot migrate the project now, since the move to the new experience has ended.

**Option 1: ask for the old findings.** If Dana still needs them, she must contact her account team or Support by January 12, 2027. The deadline matters because, starting January 21, 2027, Anthropic will delete the projects, findings and scan history stored in the earlier version. Backups and scan session records may be kept longer. Her other projects, already in the new experience, are not affected by that deletion.

**Option 2: create a new project.** Dana can set up a new project for the same repositories. It will include none of the findings from the earlier version, and both its setup and its scans are charged at token cost.

Dana wants the old findings and ongoing coverage, so she contacts Support by January 12, 2027 and creates the new project as well.